255 characters is the longest explicit label you can give a custom skill, a self-authored package of agent expertise, when creating it through the Skills API for Claude Managed Agents (beta). Other skills in the workspace may already use the same label. Give no label, and the `name` field of `SKILL.md` supplies it. The optional field for this label is `display_name`, written `DisplayName` in C# and Go and `displayName` in Java and PHP.